**Compaction error codes in token counting**

Codes beginning with `compaction_` are among those the Claude API's beta `POST /v1/messages/count_tokens` endpoint can place in `error.details.error_code`. Compaction is the feature that summarizes a conversation into a `compaction` block. Six of the codes come with HTTP status 400:

- `compaction_block_ambiguous`
- `compaction_block_misplaced`
- `compaction_content_mismatch`
- `compaction_nothing_to_summarize`
- `compaction_signature_invalid`
- `compaction_tool_changes_mismatch`

The seventh, `compaction_unavailable`, comes with HTTP status 529.